**Q: Okay, Claude registered the brand I was missing in QuickDesign. What's it supposed to do next? Do I have to ask for the ads all over again?**

You shouldn't need to. Once a brand has been added to Spy Brands, QuickDesign's competitor ad library, and the registered page has been shown for verification, the QuickDesign skill has Claude continue with whatever you originally asked for. If you wanted the brand's ads, that could be a query using the new brand's ID, filtered to active ads and sorted by most impressions:

```bash
quickdesign spy brand-ads <new-id> --status active --sort most_impressions --human
```

Depending on your request, the follow-on step might instead be `spy best-ads` or a Brand DNA scrape.